Reading the previous log of both containers reveals which value to fix when a new Claude Enterprise MCP tunnel pod keeps crashing on Helm. Start with `kubectl -n mcp-tunnel logs <pod> -c tunnel-client --previous`, then repeat the command with `-c mcp-proxy` in place of `-c tunnel-client`. Once the named value is corrected, apply the change. This is the fix for the pod status `CrashLoopBackOff`; the similar `Init:CrashLoopBackOff` uses the `check` container's log.